**Pausing an agent's sandbox and restoring its state**

A sandbox that can be paused and later restored with its full state preserved, or reached over SSH or an authenticated preview URL during a session, is one of the choices for Claude Managed Agents. One primitive covers both short bursts and agents working for hours. The supported provider that Anthropic described this way on May 19, 2026 is Daytona, whose sandboxes are stateful, long-running, full composable computers.